CLAUDE-SECURITY-RESULTS.md may contain no control characters except `\n` and `\t`, under the report spec of the Claude Security plugin for Claude Code. The report is read in a terminal, where an escape sequence can rewrite what a human sees. When a byte of that kind genuinely appears in the scanned code, the spec tells the writer to describe it rather than reproduce it.